### `categories[].id` values (TypeScript Agent SDK)

`id` is an optional identifier on each `categories` row of `SDKControlGetContextUsageResponse`, the type returned by the TypeScript Agent SDK's `getContextUsage()`. It requires Agent SDK v0.3.304 or later. The type lists thirteen values: `system_prompt`, `system_tools`, `mcp_tools`, `mcp_instructions`, `mcp_tools_deferred`, `system_tools_deferred`, `custom_agents`, `memory_files`, `skills`, `messages`, `autocompact_buffer`, `compact_buffer` and `free_space`. A later Claude Code version can send a value that the installed types don't list, so treat an unrecognized `id` as absent.

```typescript
// q is the Query object that query() returned
const usage = await q.getContextUsage();
const row = usage.categories.find((c) => c.id === "memory_files");
```